Dev has been asked to review whatever comes out once Claude has read through his team's old incidents, and he wants to know which documents will land on his desk.

The fictional web-shop example in Anthropic's On-Call Kit shows what Phase 1, Mine, produces. The first output was three drafted reference files for the failure classes, one of which is included in `examples/run1-webshop`. The second was `lessons.md`, seeded with 33 entries from the 33 mined incidents. The third was a routing tree, showing which team handles what, with two conflicts flagged.

One flagged conflict shows what Dev should look for. CODEOWNERS said `@payments-core`, while the threads showed `@risk-eng` actually responding to decline spikes. Phase 1 only flagged the mismatch; in the example it was resolved in Phase 2, Interview.